Overnight, a batch of customer records at a travel agency was changed by mistake. Five AI agents share one login, and the support lead who has to explain the error cannot tell which of them did it.

Anthropic's guide "Zero Trust for AI Agents" calls this an attribution gap: agents without distinct identities operate where their actions cannot be traced to a specific agent. The guide says identity and authentication form the foundation for every other security capability. Without verifiable identity, an organization cannot enforce access controls, maintain audit trails, or attribute actions to specific agents.

The gap also makes it impossible to enforce Least Agency, under which agents receive only the access required for their specific function. The guide's starting remedy, at its Foundation tier, is a unique cryptographic identifier for each agent instance, which appears in all logs and access requests.